The List organization users endpoint of the Claude Compliance API is called with `GET /v1/compliance/organizations/{org_uuid}/users`. It returns the current user members of the organization identified by `org_uuid`. Each member comes back as an object in the response's `data` array, carrying the user's ID, email address, full name, account creation timestamp and built-in organization role.